`ccr_session_deleted`, the Claude Compliance API activity for the deletion of a session in the cloud, is not written for every deleted session. One case is excluded: a session that is deleted because a user deleted a scheduled task. The Activity Feed records no activity of this type for such a session, so waiting longer or querying older time windows again will not surface one.